**Q:** Finance asked me what a linked customer paid Anthropic last month through our app. Can I read that off the "Your spend" column on the Claude Console's User profiles page?

**A:** No, that column is about your organization's money. For Claude Platform OAuth linked billing (beta), **Your spend** is your own cost for that profile's requests, calculated before Anthropic applies any credits. When the linked customer pays for a request, the **Requests** and **Tokens** counts go up while **Your spend** stays where it was. The amount the customer paid isn't displayed on the page, and neither are the customer's rates, so it can't answer finance's question.